**Q: Do cached plugin lists from server-managed settings carry full authority when Claude Code starts, before it has reached the server?**

They carry limited authority until the session's fetch confirms the payload. A cached `prependPlugins`, `appendPlugins` or `enabledPlugins` value can't remove Claude Code's built-in guard, change its position or turn it off before that confirmation.

A second limit depends on the machine. Where an endpoint-managed source (MDM, registry policy or a managed settings file) lists or enables plugins of its own, a plugin that only a cached server list enables counts as the user's plugin, not the organization's, until the fetch confirms the payload.